**When an MCP client sends no `Mcp-Param-{Name}` header**

Two situations call for leaving a custom parameter header off a Model Context Protocol (MCP) tool call: the argument is missing from the call's arguments, or it is present with the value `null`. A client on Streamable HTTP (protocol version 2026-07-28) MUST leave out `Mcp-Param-{Name}` in either situation, and the receiving server MUST NOT expect it to be there. The rule holds for tool parameters that the server marked with the `x-mcp-header` annotation in the tool's `inputSchema`.